A business owner whose system has no API and is not on Zapier gains more from a plain no plus a workaround than from a brittle screen-scraper they could not keep running. That is the view of `discovery.md` in the build-connector skill of Anthropic's small-business plugin, which illustrates it with a sample reply containing these options:

```
Two things that would work:
  - It can export to CSV manually. If you drop that file weekly, everything
    downstream works from it.
  - There's a scheduled report feature that emails a PDF. Messier to parse,
    but automatic.
```

Of the two, the reply favors the CSV for reliability.